**Starting from no AI and deciding whether to opt in**

One way to reach a defensible choice about AI on a creative project is to begin by assuming none will be used and let analysis settle whether and how to bring it in. Claude Academy's AI Fluency for Creative Work course has learners do this with a single real project, taking it through the full outer loop and writing one page they can stand behind. That exercise, part of the Delegation and Diligence lesson, is called The Decision Memo.